A slide-deck generator has been live for weeks, with finished decks still sitting in session folders. The team now wants its sandboxes offline and plans a quick upgrade.

For self-hosted Claude Managed Agents on Kubernetes, moving an existing install to `egress.mode: closed` permanently deletes every session's `/workspace` files, finished sessions included. The order matters:

1. Let running sessions finish.
2. Copy the files that you need.
3. Remove the sandboxes of earlier sessions, following that step of the egress gateway's install instructions.
4. Apply the edited values file:

```bash
helm upgrade cma kubernetes/chart --namespace cma -f cma-values.yaml --wait
```

A first install is simpler, because the usual command applies the mode:

```bash
helm install cma kubernetes/chart --namespace cma -f cma-values.yaml --wait
```

On Azure Kubernetes Service (AKS), meet the requirements for `closed` mode before applying it.